`user.tool_confirmation` is the event that approves or denies a tool call in Claude Managed Agents (beta). Sending it for a custom tool call with `evaluated_permission` set to `ask` remains your application's job, even when an SDK tool runner or environment worker handles permission outcomes. Those helpers act on outcomes in Python SDK 2.16.0, TypeScript SDK 1.16.0, Go SDK 2.17.0 and later, but the confirmation comes from you.